**Support reply: session creation failed, and then the MCP calls did**

Hello,

You described two failures with your Claude Managed Agents (beta) multiagent session. They come from separate checks, so here they are in order.

**The 400 error when creating the session.** Your environment is `limited`. In such an environment, the platform looks at the MCP servers declared by the agent that the session runs and by every agent in its `subagents.predefined_agents` and `workflows.predefined_agents` lists. Each server's host has to appear in `allowed_hosts`. Your researcher subagent declares `https://api.githubcopilot.com/mcp/`, and its host was absent, so creation failed even though the lead agent declares no server. Adding the host fixed it. The alternative is to set `allow_mcp_servers` to `true` in the environment's networking, which turns the check off.

**The authentication failures afterward.** With the server declared and the session running, look next at the vault credential. Its `mcp_server_url` must refer to the same server as the `url` in the researcher's `mcp_servers` entry.

You suspected the missing trailing slash in your credential. That is harmless, because both URLs are normalized before they are matched:

- Scheme and host are lowercased.
- Default ports are removed.
- Trailing slashes are removed.

Host casing, a default port and a final slash can therefore be ruled out. Three differences survive normalization and prevent a match: another path, another subdomain, or a non-default port. Put the two URLs side by side and compare those parts. If the credential points at a different path than `/mcp/`, for example, correct it so that both URLs name the same server.

Regards,
Platform support